**A colleague told me that using AI for something like data analysis means handing over the entire job. Is that how the Claude Academy course for scientists describes it?**

That is not how the lesson "See how scientists are using AI" puts it. This lesson, part of AI Fluency for Scientists (beta), looks at four kinds of work: ideas, data gathering, analysis and writing. Within each one, AI does some of the work and the scientist still does some, with the work passing back and forth between them. The lesson's key takeaway is that you decide which is which. In data analysis, as in the other three, you choose the steps that go to the AI and the steps that remain yours.